A single edit to a PTO policy can reach the final pay calculation, the cross-reference in the leave policy and three state supplements. Anthropic uses this example to explain why one skill in its employment-legal plugin exists: an employee handbook change rarely stays where it was made, and the knock-on effects should be caught while they can still be fixed rather than after they turn into inconsistencies. The skill built for this is called `handbook-updates`.